`claude_code_approvals_org_policy_updated` in the Claude Compliance API records an admin changing the organization policy setting of Claude Approvals for one GitHub organization. The change concerns either whether that GitHub organization's policy applies or which repository holds the policy. Pass the name in the `activity_types[]` query parameter to retrieve only these activities:

```
GET /v1/compliance/activities?activity_types[]=claude_code_approvals_org_policy_updated
```